Turning a plain-language description of an automation into a code-based workflow is a job that Serval, a service management platform on Claude Marketplace, assigns to a dedicated agent. Admins say what they need in ordinary words and receive a drafted workflow to review and publish. The agent doing the drafting is named Catalyst, which Serval's listing identifies as its AI agent powered by Claude.